E2e is a plugin in the Claude plugin marketplace, listed at claude.com/marketplace/plugins/e2e. Its listing summarizes its job as "Write, run and debug tests." The plugin installs the e2e package at a specific version, e2e@0.26.1, places it in Claude's plugin cache, and starts the package's MCP (Model Context Protocol) server.